Before anyone clears or repeats an attestation on the Security posture page in claude.ai, check when it was made. One that was recorded before the organization's data-handling settings began to block comments might include a written answer that the page no longer shows. That answer is deleted on clearing, and a new attestation to the control can delete it whenever the page does not refuse the save. If the answer might be needed, contact your Anthropic account team ahead of either action. The text at risk is the attestation's hidden comment.